Marta writes the internal handbook for a software team and is documenting the add-ons her colleagues use with Claude Desktop. For the one that checks code for vulnerabilities, she needs to record exactly which operations it offers and how their names are spelled.

The add-on is Black Duck Security Scanner, a plugin in the Claude marketplace that provides AI-powered security vulnerability scanning via Black Duck Signal. Its listing names two tools:

```
run_changes_security_scan
run_security_scan
```

Marta's entry lists `run_changes_security_scan` and `run_security_scan` with that spelling. Alongside them she records what the listing says about the plugin as a whole: it can scan git changes, individual files or full projects, it exposes results as MCP resources, and scanned source content is transmitted to Black Duck's remote analysis endpoint for processing.